**Asking Claude about a file attached to an email**

When a user asks Claude to summarize a file attached to a Gmail message, Claude can reach the attachment's metadata but cannot directly access what is inside it. A request that depends on an advanced Gmail filter may not be supported either, and a large mailbox can make performance vary. All three are limits of the Gmail connector, one of Claude's Google Workspace connectors.